After watching Claude Code attempt a sweeping delete, Omar wants three things: stop dangerous commands, tidy up after calls that worked, and log the ones that broke.

Three Claude Code hook events match these goals. Hooks are handlers that run automatically at lifecycle points. `PreToolUse` fires before a tool call executes and can block it. `PostToolUse` fires after a tool call succeeds, and `PostToolUseFailure` fires after one fails. For the blocking part, Omar configures a command hook whose script, `block-rm.sh`, denies any command containing `rm -rf`:

```json
{
  "hooks": {
    "PreToolUse": [
      {
        "matcher": "Bash",
        "hooks": [
          {
            "type": "command",
            "if": "Bash(rm *)",
            "command": "${CLAUDE_PROJECT_DIR}/.claude/hooks/block-rm.sh",
            "args": []
          }
        ]
      }
    ]
  }
}
```

His tidy-up script belongs on `PostToolUse`. The error log goes on `PostToolUseFailure`, because a hook placed only on `PostToolUse` is tied to successful calls.